A plant operations manager at a job shop wants an assistant for the daily paperwork: pricing custom orders, writing up bad parts, working out why a machine stopped, and reporting yesterday's output each morning. Claude for Manufacturing covers that ground. It is a plugin in Anthropic's GitHub repository anthropics/claude-plugins-official, and it bundles skills for plant work, including quoting make-to-order jobs, writing nonconformances and 8Ds, diagnosing breakdowns and reporting the morning numbers. The user describes a need and the matching skill picks it up.

Before relying on it, the manager should know its status. The plugin's README calls it a reference implementation that is not actively maintained or monitored and is not accepting contributions. Issues and pull requests may not receive a response, and the project is provided AS IS, without warranty.